The 3M-budget BrowseComp configuration is the one adopted by the Claude Cookbook's agentic search harness for the Messages API. It was chosen so that server-side compaction (beta `compact-2026-01-12`), which summarizes the history at a token threshold, is meaningful in the run. On the DeepSearchQA benchmark, most questions still finish well under 1M tokens and never trigger compaction. The Python harness expresses the budget through the `task-budgets-2026-03-13` beta as follows.

```python
"task_budget": {"type": "tokens", "total": 3_000_000}
```